Order matters when a linked bank becomes unreadable in Claude's Personal Finance (beta, US, Pro, Max and Ultra plans). With fewer than 16 banks, leave the broken entry in place, select "Link another account," and link that bank anew, answering "Switch to the new link" if prompted or "Keep both" if switching isn't available. Remove the old entry only afterward, if it remains. At the 16-bank limit the sequence flips: unlinking comes first and the new link second. The message that calls for this procedure reads "Claude can't read this bank."